Provisioning a Render Postgres instance or a Key Value instance is something an AI app or agent can do from a natural-language request, inside a workspace that the user has chosen. For Postgres the tools are `create_postgres`, `get_postgres` and `list_postgres_instances`, and for Key Value they are `create_key_value`, `get_key_value` and `list_key_value`. Render's official MCP server, listed in the Claude marketplace, provides both sets.